A bakery owner has just generated an access key for his ordering system. He asks whether he should save it in a text file for Claude, drop it into his next message, or add it to the end of a web address. None of those three places is acceptable under the build-connector skill in Anthropic's Small Business plugin. The skill says that whatever type of credential is involved, it goes into the platform's own credential storage, "never into a file, a prompt, or a URL." The rule applies to every credential type, API tokens included. In practice, the skill's example has the owner create a read-only API token and add it through the connector settings, so the key stays out of the conversation.